**If none of the bundled workers run here, what am I supposed to build?**

*Self-hosted sandbox for Claude Managed Agents, on Claude Models on Google Cloud (Anthropic managed).*

You build a custom worker that calls the Environments Work endpoints directly. It takes the place of the pre-built self-hosted workers, none of which support Claude Models on Google Cloud (Anthropic managed). That covers all four places they ship: the `ant` CLI, the Python SDK, the TypeScript SDK, and the Go SDK.

Your worker also needs access of its own, so grant it the IAM roles and permissions for environments. Self-hosted sandboxes are a beta feature, and on this offering they don't support memory stores (beta).